Two engineers on a product team disagree. One says a green test run and a clean typecheck prove a feature is done. The other says nobody has yet looked at the feature actually running. They want a clear way to divide the work.

The Verifiable React sample, a todo app in Anthropic's anthropics/cwc-workshops repository, takes a position on this. It defines verification as "runtime observation at the surface": you run the thing, drive it, and read what it actually shows. In the sample's view, tests and typechecks are the job of CI (continuous integration). A verifier has a different job, which is to confirm that the real artifact behaves. Under that framing the first engineer has described CI's job, and the second has described verification. The app is designed so that this kind of observation is built into its architecture.